Each proposed fix for the skill that lost a blind comparison is recorded with four fields: `priority`, `category`, `suggestion` and `expected_impact`. A template sample shows the shape:

```json
{
  "priority": "medium",
  "category": "error_handling",
  "suggestion": "Add fallback instructions: 'If OCR fails, try: 1) different resolution, 2) image preprocessing, 3) manual extraction'",
  "expected_impact": "Would prevent early failure on difficult documents"
}
```

The other two samples carry the priority "high", with the categories "instructions" and "tools". Such entries make up the `improvement_suggestions` array in the JSON file written by the Post-hoc Analyzer agent of the skill-creator plugin.